**Retention in Claude Enterprise**

Retention in Claude Enterprise is how long conversation content is kept before deletion. At the default, content stays indefinitely until the organization or its members delete it. Setting a custom retention window instead deletes content automatically on the organization's schedule. The shortest custom window is 30 days, and the setting has no zero-retention option. Data reached through the Compliance API follows its own retention model.